A revenue operations manager at a school-furniture supplier has a familiar complaint. Her reps receive alerts about possible government deals, glance at them, and forget them, because the alerts never reach the places where the reps actually work. Before considering another tool, she asks whether it stops at notification.

Pursuit, a plugin listed in the Claude marketplace, says it goes further. Its listing states: "And we don't just signal opportunities, we route them into your workflows so you’re constantly generating pipeline." Pipeline here means a seller's flow of prospective deals. Pursuit thus claims two steps: it surfaces public sector opportunities as buying signals, and it then routes those opportunities into its users' workflows.

The listing does not name the workflows or systems involved, so that is a detail she would need to check against her team's setup.